"Plot the results," a biologist writes to her lab's notebook coding helper. Next comes "only the second batch," then "log scale," then "actually group by plate." The developer who built the helper on Claude Opus 4.8 sees that such sessions use many tokens and occasionally end with weaker code.

Requests that start vague and fill in gradually carry a cost with Claude Opus 4.8. Ambiguous or underspecified prompts delivered progressively across multiple user turns tend to lower token efficiency, and sometimes performance too, relative to a task that is well specified from the start. The model also reasons more after user turns, which is the main reason interactive sessions use more tokens.

The developer can prompt users to supply the task, intent and constraints in their first message: "Plot second-batch results on a log scale, grouped by plate, so I can compare growth."